# Review of a rehearsal: why our ZDR status sweep found nothing

Anthropic told our company that our end customers apply to it directly for zero data retention (ZDR) on Covered Models. Each end customer has a Claude API user profile, and we route requests to one of two workspaces: one with ZDR, one with 30-day retention. Before launch we rehearsed the script that reads approvals, and it found no status for anyone.

**First cause.** The script paged through the user profiles list call, which doesn't return the approval status. Reading it for forty end customers takes forty retrieve calls, one per user profile ID.

**Second cause.** Our shared request setup sent a beta whose name starts with `user-profiles-`. Some betas with that prefix leave the status out, so approval checks now send none of them.

The corrected loop, in the Python SDK:

```python
client = anthropic.Anthropic()

for profile_id in profile_ids:
    profile = client.user_profiles.retrieve(profile_id)
    print(profile_id, profile.programs)
```

**What held up.** Our routing rule treated a missing status as not approved, which is correct. Only `active` at `programs.efs.features.data_retention_exemption.status` allows a move to the workspace with ZDR, and any other value, or none, keeps the end customer on 30-day retention. Even with `active`, an end customer that serves Claude to its own customers gets ZDR for internal use only.

**Gap found.** The script ran only when someone started it. Anthropic can withdraw an approval, and a request sent through the wrong workspace succeeds without an error, so failing traffic would never have alerted us. The sweep now runs on a schedule, and an end customer whose status is no longer `active` goes back to the workspace with 30-day retention.